**Q: What is Lindo AI? I saw the name in the Claude marketplace.**

Lindo AI is a website builder platform for agencies, according to its listing among the plugins in the Claude marketplace on claude.com. The listing sums up the offering in one line: "Create websites, pages, and blog posts with AI. Manage clients and credits."

What appears in the marketplace is Lindo AI's extension for Claude, which brings the platform's functions into a Claude conversation. Agencies are the audience that the listing names, and the extension covers both site building and client work such as assigning websites to clients.